**Is there an official way to hook Checkly up to Claude, or would I have to build something myself?**

You don't need to build it. Checkly MCP is Checkly's official MCP server, and it appears in the Claude marketplace as the "Checkly" plugin, with the identifier `checkly-mcp`. The listing has an "Add to Claude" button and sums up the plugin in one line: "Access and manage your monitors, tests, alerts, and status pages." In practice, that means Claude can work with a Checkly account through the server's tools, covering both reading information and making certain changes, such as creating a status page incident or inviting an account member.